An `if` branch guarded by an enum membership test can quietly stop running once a project moves to v1 of the Claude API PHP SDK (API version `2026-10-21`). Take an object created with `CodeExecutionTool20250825::with(allowedCallers: [AllowedCaller::DIRECT])`. Looking for the case `AllowedCaller::DIRECT` in its `allowedCallers` property gives false, with no exception to alert you. The branch runs again when the condition looks for `AllowedCaller::DIRECT->value` instead.

```php
$tool = CodeExecutionTool20250825::with(allowedCallers: [AllowedCaller::DIRECT]);

if (in_array(AllowedCaller::DIRECT->value, $tool->allowedCallers, true)) {
    // reached in v1
}
```